Ten requests is the most that Anthropic's hand-written TypeScript loop for Claude's beta browser toolset will send, even if browser calls keep arriving. Every request names `claude-opus-5-6` and sets `max_tokens` to 1024.

```typescript
const MAX_TURNS = 10;

for (let turn = 0; turn < MAX_TURNS; turn++) {
  const response = await client.beta.messages.create({
    model: "claude-opus-5-6",
    max_tokens: 1024,
    tools: [browser.toJSON()],
    messages
  });
  // answer the calls
}
```

The limit lives in the constant `MAX_TURNS`, which the Python SDK example uses through `range(MAX_TURNS)`.